A "Missing required column(s): ..." error on a TRES Finance bulk transaction upload is what wrongly named headers produce. TRES compares the header row with human-readable display names such as `Asset Identifier`, which have spaces and title case, so an underscore-joined snake_case key such as `asset_identifier` does not match. This behavior is described by `tres-upload-tx-header-validation`, a skill in the TRES Finance plugin for Claude Code.